**Ctrl+L and Cmd+K in Claude Code fullscreen**

Ctrl+L and Cmd+K in Claude Code's fullscreen mode were changed in version 2.1.238 (August 20, 2026) to always just repaint the screen. Before that release, pressing the shortcut twice acted as a shortcut for the `/clear` command, and that double-press behavior was removed. The same change stopped 1-row nvim terminals from triggering automatic `/clear` loops.